Curators at a science museum browse the commit log of their exhibit-kiosk content and ask who "Claude" is. The developer would like the agent's edits to appear under a label that the staff recognize, without rewriting history after each session.

A self-hosted Claude Managed Agents server sets the author of an agent's commits from two settings:

| Setting | Environment variable | Default |
| --- | --- | --- |
| `git.commit_author_name` | `CMA_GIT__COMMIT_AUTHOR_NAME` | `Claude` |
| `git.commit_author_email` | `CMA_GIT__COMMIT_AUTHOR_EMAIL` | `noreply@anthropic.com` |

The two are meant to be set together. Although the curators only care about the name, the developer supplies both values in the YAML settings file, for instance `Kiosk Content Agent` as the name and `kiosk-agent@example.com` as the address. A restart of the servers applies the change; under Docker Compose, the command is `docker compose restart cma-server`, run from the directory that holds the file.